Halfway through a survey analysis in Cowork, a graduate researcher named Amara decided to carry on with work that runs only on her laptop. Her plan was to write a two-page recap of everything decided so far and paste it into a fresh session.

She can bring the task itself along instead. Claude Code in the Claude Desktop app is the place for new tasks that run only on the computer, and a Cowork task moves there in three steps:

1. Open the Cowork task and select **Download task data**.
2. Unzip the download, then open the resulting folder in Claude Code.
3. Run the command below.

```
/port-task-data
```

The command lets Amara pick up with her context, so the handwritten recap is unnecessary. Unzipping comes first, since what she opens in Claude Code is the folder.